**Q: When I register a new rule in `anthropic-java-detekt-rules`, I assume I just append it to the bottom of the provider and leave it off by default. Is that the convention?**

No, on both counts. In this module of the anthropics/anthropic-sdk-java repository, which holds the Java SDK's custom detekt rules, a new rule is registered in `AnthropicRuleSetProvider.kt` in alphabetical order, so it goes wherever its name sorts. Its default entry belongs in `src/main/resources/config/config.yml`, is likewise placed alphabetically, and is set to `active: true`. These are the second and third of five steps for adding a rule. Enabling the rule under `anthropic:` in `config/detekt/detekt.yml` is a separate step that follows them.